**Call-site checklist: traced Claude API requests in a PHP codebase**

Go through each place where the application talks to the Claude API, after OpenTelemetry has been registered, and match it to one of these cases.

**☐ Messages calls that belong to a conversation.** With the Anthropic PHP SDK, a conversation ID for tracing is set on the individual call through `requestOptions`:

```php
$message = $client->messages->create(
    maxTokens: 1024,
    messages: [['role' => 'user', 'content' => 'Hello, Claude']],
    model: 'claude-opus-5-6',
    requestOptions: ['openTelemetry' => ['conversationId' => 'conv_42']],
);
```

Confirm the nesting: `openTelemetry` outside, `conversationId` inside.

**☐ Session events.** The beta method `$client->beta->sessions->events->send()` expects `$session->id` in first position, followed by `events`. Check that a user message uses the type `user.message` and that `content` is a list of blocks instead of a bare string.

**☐ SDK calls inside one of your spans.** Where code has started `$span` and holds `$scope` from `$span->activate()`, the SDK call goes in `try` and the cleanup in `finally`, with `detach()` ahead of `end()`:

```php
try {
    $client->beta->sessions->events->send(
        $session->id,
        events: [[
            'type' => 'user.message',
            'content' => [['type' => 'text', 'text' => 'List the failing builds']],
        ]],
    );
} finally {
    $scope->detach();
    $span->end();
}
```

**☐ Requests that bypass the SDK.** Raw HTTP code and other clients are not shut out of tracing. Before sending, they write the active span's trace context into the request headers, which ties the API spans to the application's trace:

```php
use OpenTelemetry\API\Trace\Propagation\TraceContextPropagator;

TraceContextPropagator::getInstance()->inject($headers);
```

Verify that the `$headers` passed to `inject` are the ones the request actually sends.